A developer reading through a set of manufacturing skills expects each one to have its own instruction about citing where its numbers came from. She finds the requirement written once, in a shared place, and wonders why it was organized that way.

She is looking at Claude for Manufacturing, a plugin in the anthropics/claude-plugins-official repository. Its handoff contracts define the data shapes passed between skills, and the contracts README explains the choice. Provenance, meaning a record of where a worked-out value came from, is required independently for extracted RFQ (request for quote) fields, quote cost lines, cited work orders, recurrence findings and trade study scores. Because the same need turns up separately in all of those places, the README makes it "a contract rule rather than six separate skill rules." Every contract inherits it.